OpenAI's tokenizer, `tiktoken`, reports too few tokens when it is applied to text meant for Claude models. For typical text its figure is about 15-20% too low, and for code or non-English input the gap is much larger. Do not use it to size Claude requests. The Claude API offers the `count_tokens` endpoint (`POST /v1/messages/count_tokens`) for accurate counts, and it should be called with the model ID that will handle inference.